**Agent scripts that execute inside your server**

Operators of a self-hosted Claude Managed Agents server should know that agents' scripts can execute within the server itself, and that no setting has to be switched on for this to be possible. Whether to leave it that way is your choice to make. The capability responsible is dynamic workflows, which is in beta and enabled by default.